Before recommending a tool to his team, Tomasz, an operations lead at a small agency, wants a plain inventory of its parts so he can match them to the people who handle websites, search, app ads, local listings and client reports.

For OG Ads Manager, a plugin in the Claude marketplace, the "What's included" list names six components, each of which works with Opus Growth:

- `ai-server`: websites hosted on Opus Growth AI Server
- `analytics-search`: Google Analytics 4 and Google Search Console
- `apple-ads`: Apple Ads, formerly Apple Search Ads
- `business-profile`: Google Business Profile, the Google Maps listing
- `chatgpt-ads`: ChatGPT Ads, also called OpenAI Ads
- `client-reporting`: marketing reports

With that list, Tomasz can point his web developer to `ai-server`, his local-listings specialist to `business-profile` and his account managers to `client-reporting`.